**Usage and Cost Analytics API: effective range versus requested range**

The Usage and Cost Analytics API (beta) on Claude Platform rounds both timestamps down before it reports anything. The target is a UTC bucket boundary when `time_bucket_width` is set and the hour when it isn't. With `time_bucket_width=1h`:

| Parameter | Sent | Treated as |
|---|---|---|
| `starting_at` | `2026-09-01T10:43:00Z` | `2026-09-01T10:00:00Z` |
| `ending_at` | `2026-09-01T15:43:00Z` | `2026-09-01T15:00:00Z` |

The response therefore covers 10:00 to 15:00 UTC and ends 43 minutes before the requested end.